**The session refuses to leave the terminal during a watch**

Ingrid, a release engineer, has a `/ship` watch on in Claude Code and wants her terminal back for other work. She types `/background`, and the session stays where it is. She remembers the command moving such a session before.

This behavior arrived in Claude Code v2.1.331. The `/background` command turns a conversation into a background session, one that runs without a terminal attached and appears in agent view (research preview). That release made two changes. It stopped `/background` from moving a session while a `/ship` or `/steward` watch is on, and it stopped either kind of watch from starting in a background session.

Earlier versions let a watch start in a background session, and `/background` moved the session and ended the watch. On v2.1.331 or later, Ingrid should start the watch in a foreground session and use another terminal window in the meantime.